**Portability of Claude Opus 5.6 thinking blocks across models**

Claude Opus 5.6 thinking blocks aren't carried over to other models. When a request addressed to a different model includes them, the API drops them. Claude Opus 5.5 differs here, as its blocks carry over to several other models. Your client shouldn't remove the blocks itself: by continuing to send the complete history, you let Claude Opus 5.6 read them again should the conversation return to it.